**Q: Porting a self-hosted Managed Agents worker from Python to Go. What's the equivalent of `beta_agent_toolset_20260401`, and what exactly does it return?**

In Go, call `agenttoolset.BetaAgentToolset20260401(env)`. The three SDK spellings are:

| SDK | Call |
| --- | --- |
| Python | `beta_agent_toolset_20260401(env)` |
| TypeScript | `betaAgentToolset20260401(ctx)` |
| Go | `agenttoolset.BetaAgentToolset20260401(env)` |

The argument is an `AgentToolContext`, the execution context that defines the working directory and path policy for tool calls. The function returns the six standard tool implementations: `bash`, `read`, `write`, `edit`, `glob` and `grep`. Pass that list as `Tools` to Go's `client.Beta.Sessions.Events.NewToolRunner()`. The context's path confinement covers the five file tools and does not constrain `bash`. Managed Agents is in beta.